Changing platforms sometimes rescues an older computer use declaration, but in one case it cannot. When the model is Claude Mythos 5.2, Claude Fable 5.2 or Claude Sonnet 5.5, a particular desktop control tool is rejected everywhere, Amazon Bedrock included, and that tool is `computer_20250124`. Read the date suffix carefully, because Bedrock's continuing acceptance for these models covers only `computer_20251124`. Replace the rejected entry with the computer toolset:

```json
{"type": "computer_toolset_20260801"}
```